Invitations to a Claude training session should go to everyone in an accounting firm's Claude Enterprise organization, and the mailing script needs names and addresses. So far the list has been typed by hand.

The Compliance API's List organization users endpoint returns them for one organization:

```bash
curl --fail-with-body -sS -G \
  "https://api.anthropic.com/v1/compliance/organizations/91012d09-e48b-438e-a489-1bebfd8fa6f9/users" \
  -H "x-api-key: $ANTHROPIC_COMPLIANCE_ACCESS_KEY" \
  -H "anthropic-version: 2026-10-21" \
  --data-urlencode "limit=500"
```

Each record has `id`, `full_name`, `email`, `organization_role` and `created_at`, and results are sorted by organization join date ascending. When `has_more` is `true`, `next_page` goes back as the `page` parameter.

The scope needs care. This endpoint requires `read:compliance_user_data`, not `read:compliance_org_data`. A script that lists organizations and then their users should use a Compliance Access Key created with both scopes; otherwise the users call returns 403 Forbidden.